Shared Line Appearance and Shared Line Group are separate tags in the Zoom Phone API, and they differ sharply in size. Shared Line Appearance holds one operation, which lists shared line appearances:

```
GET /phone/shared_line_appearances   listSharedLineAppearances
```

Shared Line Group holds 16 operations under `/phone/shared_line_groups`, covering the groups themselves, their members, their phone numbers and their policies. These counts come from the Phone inventory in the partner-built Zoom plugin in anthropics/knowledge-work-plugins.